**I have a claude.ai refresh token. Can `claude auth login` skip the browser, and can I reuse the token on several machines?**

Skipping the browser works, but reuse doesn't. When `CLAUDE_CODE_OAUTH_REFRESH_TOKEN` holds an OAuth refresh token for claude.ai authentication, Claude Code's `claude auth login` exchanges it directly. The exchange replaces the token, so it works once.

You must also set `CLAUDE_CODE_OAUTH_SCOPES` to the space-separated scopes the token was issued with:

```bash
export CLAUDE_CODE_OAUTH_REFRESH_TOKEN="your-refresh-token"
export CLAUDE_CODE_OAUTH_SCOPES="user:profile user:inference user:sessions:claude_code"
claude auth login
```

Those scopes are an example, so use the ones your token actually carries. Claude Code ignores both variables in project and local settings, so neither will take effect from there.